No separate image file appears in Anthropic's button samples for Claude Platform OAuth, a beta that may change. The graphic is written into the link itself, as the first thing inside `<a>`, with the label after it. Its opening tag sets both dimensions to 20, uses a `0 0 24 24` view box and carries `aria-hidden="true"`:

```html
<svg xmlns="http://www.w3.org/2000/svg" viewBox="0 0 24 24" width="20" height="20" aria-hidden="true">
```

That inline SVG is the Claude logo, on the sign-in button and the Linked billing button alike.